An agent's context is shaped at many moments: when a tool is invoked, when a resource is accessed, when an LLM completion is produced. Agreeing on one standard way to intercept, validate, and transform those operations at key points in the agentic lifecycle is the job that the Model Context Protocol (MCP) project gave to a dedicated body. That body is the MCP Interceptors Working Group, first chartered on 2026-04-21 to produce specification extensions and reference implementations.